All that a developer at a craft-beer subscription service knows is that the CloudFormation deploy for her new bucket failed, with no `Fn::Select` error. She plans to rerun it verbosely and paste the result into an email.

When the deploy is for customer-owned storage on Amazon S3 under Enterprise Frontier Safeguards (EFS, in beta), there are two places to find the reason:

- The two read-only commands that the **Create in AWS** step of the Claude Console's **Connect storage** dialog shows below the deploy command.
- The stack's **Events** tab in the AWS CloudFormation console.

Should the reason remain unclear, send all of the output to your Anthropic account team. Skip the verbose rerun: don't add `--debug` to any command, because debug output can include your AWS session token.